Running the server command by itself, outside the client, shows whether a Model Context Protocol (MCP) server starts at all; together with a look at the server path, that is the response to `Connection closed` in the MCP Kotlin tutorial client. Environment variables explain two other messages. Variables that a tool depends on are the thing to verify after `Tool execution failed`, and a missing Anthropic key variable is what `ANTHROPIC_API_KEY is not set` points to.